**Ctrl+Z and Cmd+Z after an edit by Claude in Word**

Pressing Ctrl+Z on Windows, or Cmd+Z on Mac, triggers Word's ordinary undo. The same keystroke takes back an unwanted revision from Claude, for instance after the prompt "Draft a mutual indemnification clause after section 8." It applies to tracked changes mode, where edits show as deletions and insertions, in Claude for Word, the Microsoft Word add-in offered on Pro, Max, Team, and Enterprise plans.